**My call to validate a zipped plugin marketplace failed. I can see the HTTP status, but where's the actual reason code?**

It's in the response body, at `error.details.error_code`. When Validate Plugin Marketplace Archive (`POST /v1/organizations/plugin_marketplaces/validate_archive`) returns one of its endpoint-specific errors, that field holds the code: `unsupported_charset` for the HTTP 400 case or `sandbox_egress_restricted` for the HTTP 403 case. Don't confuse it with `manifest_error_code` or the `error_code` inside `plugin_errors`, which belong to the validation report that arrives with HTTP 200. The endpoint can also return the API's general HTTP errors. It is part of the Plugins API, which only Claude Enterprise organizations without HIPAA readiness enabled can use.